**The default audience for Common Room contact actions**

Unless a seller asks for something broader, an enrollment, call-list push or CRM export run through the Common Room plugin draws its contacts from "My Segments". To know what those segments are, Claude is told to retrieve the `Me` object at the very start. This rule is the first step of the plugin's contact-actions skill in the anthropics/knowledge-work-plugins repository.